Rahul is a research assistant whose institute provides Claude Desktop as a custom, third-party (3P) deployment. In a typical week he brainstorms in Chat, has Cowork tidy up literature notes and debugs analysis scripts in Code. He wants to know how many tokens all of that consumes, and so far he has guessed from how long the conversations look.

He can read the figures in the app instead. Claude Desktop v1.24012.0 (2026-07-21) added a Usage page in Settings for custom deployments, as part of its 3P changes. The page shows token usage across Chat, Cowork and Code. On v1.24012.0 or later, Rahul opens Settings, goes to Usage and sees the token usage for the three areas he works in.